**Q:** Network engineer here. A Claude Code sign-in to Claude for Government ended with `The gateway's TLS certificate changed during sign-in`. We run several TLS inspection appliances. Related?

**A:** Yes, TLS inspection is the likely cause: it presented a different certificate later in the same sign-in. Configure every inspecting appliance to present the same certificate for the gateway's host on every connection, then have the user sign in again. This differs from `TLS certificate changed since you connected`, which can also follow a renewal of the gateway certificate and is handled by confirming the new fingerprint and running `/login`. Users behind inspection see the fingerprint of the certificate it presents, so publish that fingerprint to them. Claude Code in Claude for Government is in early access.